A quick text reply to a new home service lead is the last step of a flow offered by one Claude marketplace plugin. Leads arriving from Yelp, Angi, Thumbtack, CallRail and Facebook Lead Ads are captured through Zapier and entered into Jobber, Housecall Pro or ServiceTitan, and the leads are texted back fast. The component responsible is `new-lead-intake`, part of the Zapier for Home Services plugin.